**Design note: the two one-way doors in the self-hosted Claude Managed Agents move to `v1beta1`**

On Google Kubernetes Engine (GKE), automatic upgrades replace the Agent Sandbox add-on's `v1alpha1` API with `v1beta1`, and the sandboxes of self-hosted Claude Managed Agents have to move with it. Two steps of that move carry warnings about states that can't be undone, and a plan should be built around them.

*Door one: leaving GKE 1.35.* The first step needs GKE to serve both APIs, so a cluster earlier than 1.36.3-gke.1767000 is upgraded to that version or a later 1.36 version. GKE can't go back to 1.35, and rolling self-hosted Claude Managed Agents back to release 0.16.0 or earlier needs 1.35.

A product upgrade planned for the same period has a fixed order. On a cluster before 1.36.3-gke.1767000, complete the product upgrade, and begin the move only when you are sure that you will keep the new release. On 1.36.3-gke.1767000 or later, upgrade the server chart, then follow the path for your GKE version in place of the upgrade guide's `helm upgrade` for the sandbox chart.

*Door two: the stored-version record.* The fifth step patches the status of four custom resource definitions (CRDs), once per cluster:

```bash
kubectl patch crd sandboxes.agents.x-k8s.io --subresource=status \
  --type=merge -p '{"status":{"storedVersions":["v1beta1"]}}'
```

The same patch goes to `sandboxclaims.extensions.agents.x-k8s.io`, `sandboxtemplates.extensions.agents.x-k8s.io` and `sandboxwarmpools.extensions.agents.x-k8s.io`. If it is skipped, later GKE versions refuse new sandboxes. Running it early is also dangerous. Kubernetes doesn't verify that step four stored every object as `v1beta1`, and once `v1alpha1` is gone, an object that was missed can be neither read nor deleted.

*Timing.* Sandboxes can stop working from the cluster upgrade until the move ends. Practice on a staging cluster first, then choose a time when few sessions are running.